**Q: Somebody overwrote half of our Confluence runbook last week. How do I see the page's edit history through the API and get the old text back out?**

Begin with `GET /api/v2/pages/{id}/versions`, which returns the page's version history. The confluence-api skill in Anthropic's claude-tag-plugins repository gives `-modified-date` as the `sort` value for newest first. Once you know which version you want, `GET /api/v2/pages/{id}/versions/{versionNumber}` returns that single historical version, including its body.

```
GET /api/v2/pages/{id}/versions?sort=-modified-date
GET /api/v2/pages/{id}/versions/{versionNumber}
```

Other content types have their own history endpoints: `/api/v2/blogposts/{id}/versions`, `/api/v2/footer-comments/{id}/versions` and `/api/v2/attachments/{id}/versions`.